**Amazon Bedrock's ten models for the SDK toolsets**

On Amazon Bedrock, ten models work with the browser and computer use SDK toolsets, which are Python and TypeScript classes for driving a browser or desktop. The status is beta and the API is the Messages API. The ten are Claude Fable 5.1, Claude Mythos 5.1, Claude Fable 5, Claude Mythos 5, Claude Opus 5.5, Claude Opus 5, Claude Opus 4.8, Claude Sonnet 5.5, Claude Sonnet 5 and Claude Haiku 5.5. Absent from this list are Claude Fable 5.2, Claude Mythos 5.2, Claude Opus 5.6 and Claude Sonnet 5.6.